**Q: Where do I accept the Enterprise Frontier Safeguards terms, and how do I know it worked?**

As an Organization Admin, open the Programs page of the Claude Console at platform.claude.com/settings/programs. Find the **Enterprise Frontier Safeguards** card and click **Accept terms**.

If that button isn't there, use the Verification Portal: sign in at portal.anthropic.com, select your organization, and click **Accept terms**.

To confirm, return to the Programs page. An organization with access to this beta feature sees **Enterprise Frontier Safeguards** listed with a **Configure** button. Access doesn't activate it for any workspace; you turn it on per workspace as a later setup step.